The chess club's tournament tool is a plain synchronous script, and its author now wants the SDK to execute the pairing-check function whenever the agent calls it. What has to change at the top of the file?

The session tool runner for Claude Managed Agents, which runs allowed custom tool calls and sends their results, is set up in Python with the async client. Two imports and one factory call are involved:

```python
from anthropic import AsyncAnthropic, beta_async_tool

@beta_async_tool
async def check_pairings(round_name: str) -> str:  # named as on the agent
    return "No repeated opponents."

async def main() -> None:
    client = AsyncAnthropic()
    runner = client.beta.sessions.events.tool_runner(session.id, tools=[check_pairings], max_idle=None)
```

The session's ID comes first, followed by `tools` and `max_idle=None`. The author's companion event loop, which sends the `user.message`, displays replies and answers paused calls, is also written with the async client. The latest SDK should be installed, because an older runner can run a denied call.